`max_tokens` on a text-only turn raises no error in the beta tool runner of the Claude TypeScript SDK. When the message has no `tool_use` block, the loop simply finishes, and the shortened text becomes the final message that the runner returns. The situation differs when a `tool_use` block is present, since the tool input may be cut off and the loop should stop before executing it.